A memory (`mem_...`) is the unit of content in a Claude Managed Agents memory store, the public beta collection of documents that persists across sessions. It is a single text file, addressed by its `path`, for example `/formatting_standards.md`. Each one can be at most 100KB. Given that limit, the recommended layout is many small files in preference to a few large ones.